**Never set an outputs folder during ai-governance-legal setup. So the policy monitor is completely unusable for me?**

Only one of its two modes is affected. In the AI Governance plugin from Anthropic's claude-for-legal repository, the `policy-monitor` agent watches for drift between your AI governance policy and what your team does in practice, and it proposes updates. The weekly sweep requires an outputs folder to be configured, which is set during setup, so the sweep will not work until you have one. Direct-query mode, where you ask about a proposed new practice, works without the folder. Both modes are reached through `/ai-governance-legal:policy-monitor`.